Olu administers Claude Code for a university's research computing group and pushes policies to everyone's machines remotely. He once mistyped a single entry. No error appeared, and he learned days later that none of the policies in that update had taken effect.

That was how remote-managed settings used to handle a bad entry: the whole payload was dropped silently. Claude Code 2.1.169, released June 8, 2026, changed it. When remote-managed settings contain an invalid entry, the remaining valid policies apply and the validation error is surfaced.

For Olu, one typo no longer cancels the rest of an update. The faulty entry still needs fixing, so he reads the validation error, corrects that entry and publishes the settings again. Because the change arrived in 2.1.169, he asks researchers to confirm their version with `claude --version`.